**My Ralph loop breaks on Windows because Claude Code keeps ending up in WSL's bash. How do I force it to use the one from Git?**

Edit the cached copy of the plugin's `hooks/hooks.json` and give Git Bash's full path in the hook command. The Ralph Loop plugin's README gives this line as its workaround:

```json
"command": "\"C:/Program Files/Git/bin/bash.exe\" ${CLAUDE_PLUGIN_ROOT}/hooks/stop-hook.sh"
```

The command runs `hooks/stop-hook.sh`, the Stop hook that blocks Claude's exit and feeds the same prompt back, through Git Bash explicitly, without depending on what `bash` resolves to. Git for Windows has to be installed for the script to run properly. The README places the file to edit at `~/.claude/plugins/cache/claude-plugins-official/ralph-wiggum/<hash>/hooks/hooks.json`.